**How to lay out a product-manual help desk for Claude prompt caching**

A help desk that answers independent, single questions about an appliance manual can send the whole manual with every Claude Messages API request. Prompt caching makes this practical: complete long-form material, images included, fits in the prompt without increasing response latency.

1. **Lead with what is stable.** System instructions, background information, large contexts and frequently used tool definitions perform best at the beginning of the prompt.
2. **Be generous with examples.** Many prompts carry one or two sample answers. With caching you can include 20+ diverse, high-quality ones and get better performance.
3. **Pick the caching mode.** Automatic caching, a single top-level `cache_control` field, manages breakpoints for you and is the place to start for multi-turn conversations. Explicit breakpoints, set on individual content blocks, suit sections that change at different frequencies. Here the manual is fixed and the question changes on every call, so use an explicit one.
4. **Mark the right block.** The outline shows the order:

```text
Instructions                      (fixed)
Sample answers                    (fixed)
Full manual text                  (fixed)  <- cache_control here
Today's date, customer's question (varies)
```

   Writes happen only at the breakpoint. Had it been placed on the date or the question, the prefix hash would differ on each request and never match.
5. **Keep measuring.** Analyze cache hit rates regularly and adjust the layout when they slip.

Customers will see no difference in the answers themselves, because caching leaves output token generation untouched and the response is identical to an uncached one.